**So claude-tag-troubleshoot is basically just documentation for @Claude's settings, right?**

That covers only half of it. The claude-tag-troubleshoot plugin for Claude Code does two things. First, it explains the configuration model of @Claude, the agent you tag in a connected chat surface: agents, agent scopes, identity profiles, connections, GitHub repos and custom instructions, plus how settings inherit from organization to workspace to channel. Second, it works as a diagnostic. From inside a running session, it finds out why a plugin or skill you configured in admin settings isn't loading, and it tells you how to fix the problem.